**Do I need two Prometheus Operator monitors for a Claude Code self-hosted environment, one for runners and one for the orchestrator?**

One `PodMonitor` covers both the runner, which executes cloud sessions, and the optional orchestrator, which starts runners as sessions queue. It selects pods by label and scrapes the named `health` port:

```yaml
apiVersion: monitoring.coreos.com/v1
kind: PodMonitor
metadata:
  name: claude-code-self-hosted-runner
  namespace: monitoring
spec:
  namespaceSelector:
    matchNames:
      - claude-runners
  selector:
    matchExpressions:
      - key: app.kubernetes.io/part-of
        operator: In
        values: [claude-code-self-hosted-runner]
  podMetricsEndpoints:
    - port: health
      path: /metrics
      interval: 30s
```

On-demand runner Jobs and orchestrator pods match only if you label them `app.kubernetes.io/part-of: claude-code-self-hosted-runner` and give them a named `health` containerPort. Adjust the namespaces to your deployment. Self-hosted environments are in public beta on Team and Enterprise plans.